Dina Vu runs operations at a design agency on the Claude Team plan. A client review week is coming, and she wants Claude quiet in every Slack channel for those days without removing the app.

Claude Tag, the Claude assistant that answers @-mentions in Slack, has one switch for this on the Team plan: **Respond in channels**. It sits at the top of the **General** tab at **Claude's access > Channels > Slack** (`claude.ai/admin-settings/claude-tag/channels/slack`). Once Dina turns it off, an @-mention in any channel gets the reply "Claude is disabled in this channel".

Her designers can still talk to Claude privately. One-to-one direct messages from members who have connected a Claude account keep working while the switch is off.